**How to start reading activity after accepting the EFS terms in a linked Claude Console organization**

These steps apply to a Claude Console organization that is linked to a Claude Enterprise parent organization and has accepted the Enterprise Frontier Safeguards (EFS) and Enterprise Data Controls terms.

1. **Skip any enablement step.** Acceptance of the terms already turned on the Compliance API, and recording of your activity has begun. This covers your organization alone, leaving the parent and the other linked organizations as they were. You also cannot turn it back off yourself.

2. **Create a fresh Console Admin API key.** Do this after the terms are accepted, on the Admin keys page of the Claude Console (`platform.claude.com/keys/admin-keys`). There is no scope picker for this key type. The new key is restricted to your organization, which means other organizations under the same parent stay out of its reach. Reusing an older key risks the errors "Insufficient scope: Activity Feed" or "Key not restricted to the organization".

3. **Export the key.**

   ```bash
   export ANTHROPIC_ADMIN_KEY=sk-ant-admin01-...
   ```

4. **Confirm the state.** Open the Compliance page at `platform.claude.com/data-controls/compliance` and look for the **Compliance API** toggle, which is locked in the on position. For a programmatic check, call the Admin API's Get Compliance Settings endpoint with the new key and verify that `state.type` in the response equals `enabled`.

5. **Read events.** Call `GET /v1/compliance/activities`, the Activity Feed endpoint, with the key. It works even when the parent organization's Compliance API is off, because the credential is restricted to your organization.

The same Admin keys page is where you later delete the key. Compliance Access Keys, a different type, are managed in claude.ai on the API settings page, whose **Keys** section has a **Scopes** column.